A kitesurfing school's booking bot fetches the temperature that Claude requested, then pastes it into the chat as a sentence: "The function said 15 degrees." Nothing links that sentence to the request it answers.

The Claude Messages API has a defined shape for returning a client tool's output. The follow-up request appends two messages to `messages`. The first is an `assistant` message containing the previous response's `content`, unchanged, including any `thinking` blocks. The second is a `user` message with one `tool_result` block for every `tool_use` block (Claude's call request) in that response. Each result sets `tool_use_id` to the `id` of the call that it answers:

```json
{
  "role": "user",
  "content": [
    {
      "type": "tool_result",
      "tool_use_id": "toolu_01A09q90qw90lq917835lq9",
      "content": "15 degrees"
    }
  ]
}
```

The school's code should copy the `id` from the block it received and should not trim or rewrite the assistant content.